An infrastructure engineer runs Claude Code sessions on his company's own Linux machines. After an update, a sandboxed session can't edit files in the runner's base folder, and a runner whose hooks live on a slow network mount sometimes never starts.

Both symptoms match breaking changes that Claude Code 2.1.345 listed for the self-hosted runner.

The first concerns `--base-dir`. On macOS and Linux, other sandboxed sessions can edit a runner's `--base-dir` only if they start in it, or if it is allowed in user or managed settings. He can start the session in that folder or allow the folder in one of those settings.

The second concerns `--hooks-dir`. For runners that use this flag, the runner or a session can now fail to start if that folder hangs or errors for 60 seconds. A hooks folder that stalls that long explains the failed starts.